Assigning a larger coding task now and looking at the finished result later is an asynchronous way to develop software. In between, Claude carries the job forward independently while the developer is elsewhere. Claude Code supports this pattern through cloud sessions, which run on cloud infrastructure rather than the developer's machine and draw their code from GitHub repositories.